**What the Zoom Meeting SDK needs to initialize on Windows**

Three things are worth verifying when the Zoom Meeting SDK fails to initialize on Windows. Every SDK DLL should sit in the same directory as the .exe, the `InitParam` initialization structure should hold valid values, and `strWebDomain` should be "https://zoom.us". Missing DLLs or invalid initialization parameters are the stated cause of one particular runtime error: `InitSDK` returning `SDKERR_INTERNAL_ERROR`. These checks come from the Windows reference in the Zoom plugin of Anthropic's knowledge-work-plugins repository.